The most common setup error on Claude Platform on AWS affects every request from an account, and it comes from an AWS default. The platform's gateway has to obtain a JWT to forward to Anthropic, which it does with a server-side call to `sts:GetWebIdentityToken`. AWS accounts start with the STS capability for that call turned off. Enabling it once per account removes the message `"Outbound web identity federation is disabled for your account"`, whose wording names the capability: outbound web identity federation.